**What must my request builder get right?**

*Writing a shared helper for Claude Enterprise Analytics API calls. I was going to join list values with commas and set headers only where they seem needed. Any objections?*

Two changes. First, list parameters use bracket notation: the name ends in `[]`, and the whole parameter appears once for every value. A filter on chat and Claude Code looks like this:

```
products[]=chat&products[]=claude_code
```

Have the helper emit one name-and-value pair per list item instead of a joined string.

Second, attach the `anthropic-version` header to every request the helper sends, whichever endpoint of the Claude Enterprise Analytics API it calls. Setting it inside the helper means no individual call site can forget it.